Players of a text-based escape room see a countdown, and the game tells Claude Mythos 5.1 about it by attaching a "minutes remaining" line to the newest user turn. On the next request, the code deletes the old line and attaches a fresh one, assuming a temporary note leaves no trace.

It does leave one. Mythos 5.1 has preserved thinking, in which each `thinking` block's `signature` records every message before the block, and that record included the status line. Removing or rebuilding one-request content (reminders, status lines, token counts) edits history already sent, so later reasoning is dropped or the request fails. The `prefix_diff.py` pair diff reports a stripped reminder like this:

```text
messages[2] (user) content[1] (text) removed: {"text":"<reminder>Answer in one sentenc...
```

Integrations that change nothing already sent pass the Claude API's check, so earlier countdown lines should stay in the history exactly as sent.